**Q: I just became the admin for our Team plan, and my manager asked what Claude in Outlook and PowerPoint is costing us. Where do I even look?**

Start with the usage analytics dashboard in your admin console. From there you can download CSV exports of Team and Enterprise plan usage, which is how administrators track spend on Claude for M365 (Claude for Excel, PowerPoint, Word, and Outlook). The support article "View usage analytics for Team and Enterprise plans" lists the steps to generate and download a report.

One condition applies: this route works when your colleagues sign in directly with their Claude accounts. If your company connects the add-ins through a third-party platform, such as Amazon Bedrock, Google Cloud Vertex AI, Microsoft Foundry, or an LLM gateway, look at the cloud provider's billing console and the gateway's logging.